**One audit log for all compliance routes?**

*Compliance sounds administrative, so I pointed my log query at Admin Activity only. Does that catch the whole Safety Cases API on Claude Models on Google Cloud (Anthropic managed)?*

It catches one route out of five. Google Cloud writes `POST /v1/compliance/review/cases/{id}/respond`, the call that answers and closes a Safety Case, to Admin Activity audit logs. The four read routes go to Data Access logs instead:

```text
GET /v1/compliance/review/cases
GET /v1/compliance/review/cases/{id}
GET /v1/compliance/review/notices
GET /v1/compliance/review/items/{id}
```

Data Access logs are off by default, so extending the query isn't enough. Turn them on first, then search both log types to cover every compliance route.